# Your first rejected federation token: where to look

New users of Workload Identity Federation (WIF) on Claude Platform often search the response body for a clue after `POST /v1/oauth/token` returns `401` `authentication_error`. The body offers none. Its message is `Authentication failed` whichever check rejected the assertion (the JWT from your identity provider). The vagueness is deliberate, since a distinguishable error would let a caller probe rule configuration.

The real reason is recorded in the Claude Console, on the authentication history page:

https://platform.claude.com/keys/workload-identity?tab=history

An entry for a recent attempt tells you which issuer and federation rule Anthropic evaluated, which JWT claims it inspected, and which validation step failed. Reading that entry usually makes manual work on the token unnecessary.

When you do need to examine the token, put the assertion you sent in a shell variable named `JWT` and decode its payload:

```bash
jq -rR 'split(".")[1] | gsub("-";"+") | gsub("_";"/") | @base64d | fromjson' <<< "$JWT"
```

That decode is the first of six steps, which you take in this order:

1. Decode the JWT.
2. Compare `iss` with the registered issuer.
3. Compare `aud` with the rule.
4. Compare `sub` and each entry of the rule's `claims` map.
5. Inspect the time claims `exp`, `nbf` and `iat`.
6. Confirm that the JWKS, the issuer's set of public signing keys, is reachable.

Keep the issuer and rule configuration open beside the decoded output, because steps 2 through 4 compare the token's claims with what you registered.